The campaign-plan skill in Anthropic's Marketing plugin writes briefs that include Target Audience and Key Messages sections. Target Audience describes a primary segment, a secondary segment if applicable, their pain points and motivations, where they spend time (channels, communities, publications), and their buying stage: awareness, consideration, or decision. Key Messages contains a core campaign message in one sentence, 3-4 supporting messages tailored to audience pain points, variations by channel if different tones are needed, and proof points or evidence for each message.